GitHub's token-request endpoint, exposed to the runner as `ACTIONS_ID_TOKEN_REQUEST_URL`, remains usable from the start of a job to its end, so a fresh JWT can be fetched at any moment. That matters for Workload Identity Federation (WIF) jobs that call the Claude API for longer than the Anthropic access token lives, because the Anthropic SDK needs a current GitHub JWT to refresh. You can rerun the fetch step periodically or run it in a background loop to update the token file. Every SDK except Java can instead take a token provider that calls the endpoint directly.